# What moves and what stays in split metadata

Split metadata is a way to make OAuth sign-in work in Claude Enterprise when an MCP server sits behind an MCP tunnel and Claude can't reach its authorization server directly. You edit two metadata documents so that Claude's calls go to a tunnel hostname, which is a route's name plus the tunnel domain. The authorization server needs its own route first. Here that route is named `auth`.

**Finding the file.** The usual file is `/.well-known/oauth-authorization-server`. A server that publishes nothing but `/.well-known/openid-configuration` has that file edited instead. An `issuer` with a path extends the location, so the path `/realms/example` leads to `/.well-known/oauth-authorization-server/realms/example`.

**Sorting its values.**

| Value | After the edit |
| --- | --- |
| `issuer` | The route's tunnel hostname |
| Token and registration endpoints | The route's tunnel hostname |
| Revocation or userinfo endpoint, if any | The route's tunnel hostname |
| `authorization_endpoint` | A hostname that browsers can reach, such as `https://sso.example.corp/authorize` |
| `jwks_uri` and any introspection endpoint | Kept on a hostname that the MCP server can reach |
| `code_challenge_methods_supported` | Still contains `S256` |

The table follows the caller. Claude uses the tunnel hostname, and a tunnel hostname accepts connections only from Claude, so the addresses for browsers and for the MCP server stay off it.

**The second document.** The MCP server's `/.well-known/oauth-protected-resource` has to name the new `issuer` in `authorization_servers`, character for character and with its path if it has one. For an MCP server on a route named `docs`:

```json
{
  "resource": "https://docs.abc123.tunnel.anthropic.com/mcp",
  "authorization_servers": ["https://auth.abc123.tunnel.anthropic.com"]
}
```

Clients on your own network that read these documents can't sign in after the edits.